Whenever the server cannot make up its mind about an action, a food-truck ordering tool shows the owner an Approve button. Usually the button works, but on some days pressing it returns a 400 error.

The tool keys its button on the wrong field. In a Claude Managed Agents `auto` evaluation, `reason_code: "indeterminate"` says that the server reached no determination, and it comes with either of two outcomes:

```json
{ "type": "auto", "evaluated_permission": { "type": "ask", "reason_code": "indeterminate" } }
{ "type": "auto", "evaluated_permission": { "type": "deny", "reason_code": "indeterminate" } }
```

With `"ask"`, the call is paused and awaits approval. With `"deny"`, the call was not held for approval, so there is nothing to confirm. A `user.tool_confirmation` for an event whose `evaluated_permission` is not `"ask"` is rejected with a 400. The button should appear only when the event's top-level `evaluated_permission` is `"ask"`.